**`claudeAiImport` and `enabled` in Claude Desktop on 3P**

`claudeAiImport` is the managed configuration setting that controls the import wizard in Claude Desktop on third-party (3P), the wizard that copies in claude.ai history and earlier local sessions. The wizard is off by default. An administrator turns it on by setting `claudeAiImport` with `enabled` set to `true`. Until that happens, Settings either has no **Import & export** page, or the page lacks the **Import…** button and reports that import is turned off.